Elena, a jewelry designer who works from a laptop, wants Claude to help with her ring models in Autodesk Fusion. Hearing the word "server," she assumes she will have to rent one somewhere online and asks where the connection actually runs.

It runs on her own laptop. The Fusion MCP server, the component that connects Claude to a live Autodesk Fusion session, uses a local-only connection: the MCP server runs on the user's machine. According to the Autodesk Fusion listing in the Claude marketplace, this arrangement keeps design data private and secure.

The setup reflects that local design. Elena needs Fusion installed and running locally, she enables the server inside Fusion under Preferences > General > API > Fusion MCP Server, and she installs Claude Desktop and configures it with the correct port.